**How to preinstall plugins and skip first-start setup in Claude Desktop on 3P**

This procedure suits an administrator who has already chosen the team's plugins and wants Claude Desktop on 3P to open without onboarding prompts. It uses two managed-configuration keys.

1. Set `disableFeatureDiscovery` to `true`. This boolean ("Hide feature announcements", default false, since version 1.21459.0) hides the "What's new" nudge after an update and the new-feature tips. Release notes stay available to users who open them.
2. Account for its second effect. In Claude Desktop, the key also skips the first-start question about a new user's role, along with the guided setup of plugins and connectors that comes after it. Anyone who wants that setup can start it with `/setup-claude`.
3. Add your marketplace to `allowedPluginMarketplaces` and choose its `installationPreference`. With `available`, the default, users add plugins themselves. `auto_install` ("Added by default") installs the plugins, including ones added later, and a plugin that gets removed stays removed. `required` reinstalls at every sync, and `by_plugin` takes per-plugin settings from the `plugins` field.
4. Pin the source if the host is public. There, `auto_install` and `required` need a full commit SHA in `ref`, or `manifestSha256` when `source` is `url`. Private repositories fetched with a credential are exempt, as are four marketplaces that Anthropic curates when no `ref` is set.

```json
{
  "disableFeatureDiscovery": true,
  "allowedPluginMarketplaces": [
    {
      "source": "github",
      "repo": "example-org/public-plugins",
      "ref": "<full commit SHA>",
      "installationPreference": "auto_install"
    }
  ]
}
```

A branch or tag name in `ref` would not satisfy the pin for this public repository.